As an advisor model, Claude Opus 5.6 (`claude-opus-5-6`) comes with a condition: it requires data retention. In the Claude API's advisor tool (beta), where a more intelligent advisor gives planning guidance to the request's executor model, naming `claude-opus-5-6` returns `400 invalid_request_error` if the organization doesn't meet that requirement. Such an organization sets the tool's `model` to Claude Opus 5.5:

```json
{"type": "advisor_20260301", "name": "advisor", "model": "claude-opus-5-5"}
```

The replacement must still form a valid pair with the executor.